**Porting a plugin-access script from Python to Go and Java**

*My Python code uses `installation_preference`. Do the other Claude SDKs keep the snake_case names?*

Java, PHP, C# and Go each use a different casing for these Plugins API fields (Claude Enterprise only):

| API field | Java, PHP | C#, Go |
| --- | --- | --- |
| `installation_preference` | `installationPreference` | `InstallationPreference` |
| `organization_installation_preference_inherited` | `organizationInstallationPreferenceInherited` | `OrganizationInstallationPreferenceInherited` |

The first field is the value you send when setting who can use an organization-owned plugin: `required`, `auto_install`, `available` or `not_available`. The second tells you whether the plugin still inherits its marketplace's default, and it turns `false` once the `organization` target has been set. Your Go port uses the capitalized names and your Java port the lower-camel-case ones.